# How to connect Claude for Government to a SAML identity provider

A tenant administrator sets up SAML single sign-on for Claude for Government on the Identity and access page. The identity provider (IdP) is the agency's sign-in service, such as Microsoft Entra, Okta, or ADFS.

1. **Check how the provider signs.** The provider must sign the SAML assertion. A signature on the response alone is not enough.
2. **Paste the metadata.** Download the provider's federation metadata XML file and paste the full document into the **IdP metadata XML** field. Claude for Government reads the metadata from what you paste and never fetches it from a URL.
3. **Adjust attribute names if needed.** For SAML, the email default covers the common attribute names, and the name defaults are `firstName` and `lastName`. If your provider sends the email, first-name, or last-name fields under other names, open the **Attribute mapping** panel in the SAML section. The OIDC section has the same panel, where the defaults are the `email`, `given_name`, and `family_name` claims.
4. **Confirm the target.** Once SAML is active, the single sign-on card shows the Entity ID and SSO URL extracted from your metadata. Compare them with the provider you intended to connect.
5. **Tell people where to start.** Sign-in begins in a Claude app, such as Claude Desktop through **Sign in with your organization**, or in the web portal in a browser. Claude for Government then sends the person to the provider. Starting from the application's tile in the provider's app portal, such as Microsoft My Apps, is not supported, and neither is a sign-in test in the provider's admin console.

Saving a single sign-on configuration takes effect immediately for everyone, including you. Select **Test sign-in** after saving to check the connection with your own account while you stay signed in.